**Q: Apart from the ones ending in _load, what get_ tools does the RainFocus connector give Claude?**

There are twelve, in two groups. Seven tools in the RainFocus connector for Claude have DataDump in their names:

```
get_entityDataDump_attendee
get_entityDataDump_exhibitor
get_entityDataDump_session
get_boothDataDump
get_scheduleDataDump
get_interestDataDump
get_exhibitorInterestDataDump
```

The remaining five follow neither the data dump pattern nor the _load pattern:

```
get_attribute_search
get_meetingProgram
get_rooms
get_sessionAttendance
get_session_attendance
```

The last two names look almost alike, but get_sessionAttendance and get_session_attendance appear as separate entries in the connector's Claude marketplace listing. Adding the nine _load tools to these twelve gives the 21 get_ tools listed.